**`stream.renderVideo` in the Zoom Video SDK**

`stream.renderVideo` draws a user's video in a Zoom Video SDK web app. As used in the custom video guide of the partner-built Zoom plugin for Claude, it takes a target element, a user ID, a width and height, an x and y offset, and a quality level from 1 to 4. To show the local user's own video, the guide first starts the camera and then renders at 1280x720, offset 0,0 and quality 3, with the ID taken from `client.getSessionInfo().userId`.

```javascript
await stream.startVideo();
await stream.renderVideo(
  document.querySelector('#my-video'),
  client.getSessionInfo().userId,
  1280, 720,  // width, height
  0, 0,       // x, y offset
  3           // quality (1-4)
);
```